**`~/.local/bin/claude` and `%USERPROFILE%\.local\bin\claude.exe`**

`~/.local/bin/claude` is where the Claude Code installer places the program on macOS and Linux, and `%USERPROFILE%\.local\bin\claude.exe` is the Windows location. Shells look for programs in the directories listed in PATH, so that folder has to be on the list for `claude` to run by name. After a successful installation, a `command not found` or `not recognized` error for `claude` means the install directory isn't in your PATH.